Tomás maintains an order system for a garden supplier whose cancel function answers only yes or no. He assumes he must write friendly message templates before connecting a chatbot to it.

The Claude Cookbook customer service agent recipe (Python SDK, published April 3, 2024, code configured for `claude-opus-5-5`) shows a bare boolean being enough in its sample run. Its simulated tool is this:

```python
def cancel_order(order_id):
    if order_id in ["O1", "O2"]:
        return True
    else:
        return False
```

The value goes back to the Claude API in a user message as a `tool_result` block, which carries a tool's output and the ID of the `tool_use` block that requested it:

```python
{"type": "tool_result", "tool_use_id": tool_use.id, "content": str(tool_result)}
```

For order O1 the result was `true`. Claude turned it into a customer-facing sentence: "Based on the confirmation received, your order O1 has been successfully cancelled. Please let me know if there is anything else I can assist you with."